**I've been using Claude Code for a while and just noticed Talk to Claude. I assumed it was dictation, where my speech gets turned into one prompt and that's the end of it. Is that all it does?**

No, it goes further than a single spoken prompt. Selecting Talk to Claude in a Claude Code session on web or desktop starts a voice conversation with Claude. From there, Claude Code keeps the conversation going: it does what you ask and reports back to you. The exchange is an ongoing one in which your requests get acted on and you hear back about them. This voice feature is in beta on the Pro, Max, Ultra, and Team plans.